Provisioning a workspace, connecting data sources and sinks, carrying out processor lifecycle operations, running debugging diagnostics and sizing a tier are all tasks in MongoDB Atlas Stream Processing (ASP) workflows. Within the Claude marketplace plugin MongoDB (Self-Managed MCP), the skill that manages these workflows and handles those five tasks is `mongodb-atlas-stream-processing`.